A freelance programmer reads about Claude writing sample inputs for prompts and about viewing the results of different prompts next to each other, and wonders whether these tools are limited to certain accounts. Anthropic answered this in its July 9, 2024 announcement of prompt evaluation in the Anthropic Console: test case generation and output comparison were available to all users on the Console. Test case generation has Claude produce input variables for a prompt, and output comparison places the outputs of two or more prompts side by side. As of that announcement, the freelancer, like any other Console user, could use both. Anthropic pointed readers to its docs for more on generating and evaluating prompts with Claude.